**Q: I assume I give `srt-proxy` an allowlist of its own and it enforces that. Is that how it works?**

No. `srt-proxy`, the standalone HTTP proxy from Anthropic's Sandbox Runtime (anthropics/sandbox-runtime), holds no policy of its own. Every request it would forward is first decided by a separate process called the decider, and a request goes out only when the decider allows it.

The embedding host, which is the program that runs the workload elsewhere and points its traffic at the proxy, also runs the decider. So the host runs both processes, and the rules about what may leave belong in the decider rather than in the proxy.